**Q: We enrolled in Access Transparency last week but have been calling the Claude API for much longer. Does it cover our older requests too?**

Not reliably, because Access Transparency is not guaranteed to be retroactive. It covers human access by Anthropic personnel to content written to the Claude API on or after your enrollment date.

You might still see `anthropic_access` events, the human-view records on your Compliance API Activity Feed, for content written before enrollment. Such an event is not an error. It also doesn't imply that all older content is covered, so a lack of events for pre-enrollment content proves nothing. Treat the enablement date as the start of reliable coverage, and allow for a delay of up to 2 hours between enablement and your content being covered.